Rosa administers desktops for a logistics firm and is adding a vendor's shipment-tracking tools to Claude Desktop on 3P. The vendor gave her a registered OAuth client ID and a secret, and she now needs to tell the app which sign-in service it may send people to.

The tools are a remote MCP server, so they get an entry in `managedMcpServers` with `transport` set to `http` or `sse`. Because she registered the client herself, the OAuth mode is **Bring your own client** (`byo`). In that mode `oauth.authorizationServer` lists the issuer URLs the OAuth sign-in may use, written as a JSON array of strings. Presets pre-fill it, and the identity provider's admin can supply the value if she is unsure. Without `clientId` beside it, the app drops the entry.

```json
"oauth": {
  "mode": "byo",
  "clientId": "<client-id>",
  "clientSecret": "<client-secret>",
  "authorizationServer": ["https://login.example.com"]
}
```